After you install a Claude Code plugin in the terminal, the summary may report a load error rather than success. Two wordings signal this: `The plugin couldn't` and `Part of the plugin didn't load`. To find out what went wrong, run `/plugin` in the session and open the tab named **Errors**, where the reason is listed.